While building a booking site with Claude Code in the Claude Desktop app, Lena keeps switching windows between her running app, a library's reference pages and the team's bug list, which she signs in to with her Google account.

The Browser pane in Desktop's Code tab holds all of these. It is a tabbed browser, so documentation, issue trackers or any other site can sit next to the running app. Lena opens it with **Cmd+Shift+B** on macOS; on Windows the shortcut is **Ctrl+Shift+B**. Selecting **Browser** opens it too.

Signing in works inside the pane, including popup sign-in flows such as Google OAuth, so she can log in to the bug list there. The pane uses a browser profile separate from her personal browser.